A lecture-capture coordinator at a college is setting up access so that staff can see which cloud recordings exist and then retrieve them through Claude. She asks whether one permission covers both.

Testing reported in the Zoom plugin's MCP error reference (partner-built, in anthropics/knowledge-work-plugins) showed two different scopes, the named permissions on an access token. The missing-scope error for the Zoom MCP tool `recordings_list` named `cloud_recording:read:list_user_recordings` or its admin/master variants. The missing-scope error for `get_recording_resource` named `cloud_recording:read:content`.

She therefore requests both: a list scope for `recordings_list` and the content scope for `get_recording_resource`. The same reference describes what likely happens otherwise. With a token that has list scope but not content scope, recording search and listing work while transcript-capable retrieval fails.